A wedding-planning startup runs an agent on the Claude API that contacts vendors, compares quotes and builds a schedule. Simple events take about 12 turns and elaborate ones about 24. The team expected elaborate events to cost twice as much, but they cost closer to four times as much.

This is how agentic tasks bill. Every request carries the whole conversation so far: the system prompt, the tool definitions and each earlier turn. Turn 24 pays for everything that turns 1 to 23 accumulated, so total task cost rises with roughly the square of the turn count.

Prompt caching is the fitting lever. The history is still sent on every turn, but the part already cached is billed at the cache-read rate, a small fraction of base input that differs by model. The team should enable it before trying other savings and keep it on.